**Email invitations to Claude artifacts: expiry and limits**

Email invitations, in beta on Pro, Max, Ultra, Team, and Enterprise plans, give specific people access to a Claude artifact. A pending invitation, meaning one that hasn't been accepted, expires after 30 days, while an accepted invitation doesn't expire. Each artifact can have up to 50 invited people from outside your organization, and both pending and accepted invitations count toward that number. The invitation emails are in English.